A 3D-printing shop wrote its quoting agent's tool runner with the official SDK, and has already done the general production setup for its self-hosted Claude Managed Agents server: one container per session, the work item's secret in a file named by `ANTHROPIC_WORK_SECRET_FILE`, and a reachable `ANTHROPIC_BASE_URL`. Because this is an SDK worker, two further requirements apply.

First, build it on the latest SDK version. That version's worker waits for approval where a tool call needs it and never runs a call denied by a policy. Earlier versions run every call on arrival.

Second, don't take the "Run the SDK worker inside the sandbox" samples unchanged. They read the environment key, and a session's container must not get `ANTHROPIC_ENVIRONMENT_KEY`, since the server accepts it for every session in the environment. As written, they don't work in this setup.